A Model Context Protocol (MCP) server on version 2026-07-28 SHOULD state which software it is on each response it sends, except when it has been specifically configured otherwise. It does so with an `Implementation` object, which must contain `name` and `version` and may leave out its remaining fields. This unverified self-description travels in the result's `_meta`, under the optional key `io.modelcontextprotocol/serverInfo`.